`client.beta.models` exposes model information in the beta namespace of the Anthropic Python SDK. `retrieve(model_id)` sends GET /v1/models/{model_id} and returns one `BetaModelInfo` for the model named by `model_id`. `list(**params)` sends GET /v1/models and returns `SyncPage[BetaModelInfo]`. The page type for this listing is `SyncPage`, not the `SyncPageCursor` type that `client.beta.agents.list` returns. In the example, `client` is the SDK client.

```python
model = client.beta.models.retrieve(model_id)  # BetaModelInfo
models = client.beta.models.list()             # SyncPage[BetaModelInfo]
```